**`phase_started_id`: what's it for?**

It links the end of a phase to its start. In Claude Managed Agents (beta), a dynamic workflow run reports each phase with a pair of events. `workflow_run.phase_started` carries `workflow_run_id` and `workflow_run_phase_id`. `workflow_run.phase_ended` carries those same two fields and adds a third, `phase_started_id`.

Use that third field whenever you pair an end with a start. Today a run's phases execute one at a time, in the order of the `phases` list and each at most once, so matching by position would appear to work. The API doesn't promise that behaviour, though. Code that matches on `phase_started_id` and tolerates more than one open phase keeps working if it changes.